An agent loop on the Claude API that sends its next request within seconds has no need for a cache entry that lasts an hour. Anthropic ran a small bug-triage agent without pauses and found the shorter lifetime saved roughly 15% to 18% on Claude Opus 5.5 and roughly 19% on Claude Sonnet 5.5 relative to the 1-hour option. For that traffic pattern, whichever Claude model is in use, stay on the 5-minute default prompt cache duration.